Native iOS charts are how Claude on iOS displays health insights from Apple Health data, directly in the conversation. Bar charts compare activity across days or weeks. Line charts track trends over time, such as pace, heart rate and weight. Progress indicators show goals and milestones. Tapping a chart element reveals more details about that specific data point. The charts belong to Claude's health features, which are in beta, require a Pro, Max or Ultra plan, and are limited to the US.